Bot-to-agent escalation is one of five Zoom Virtual Agent scenarios in the virtual-agent skill of the Zoom plugin, a partner-built Claude plugin in anthropics/knowledge-work-plugins. Its recommended sequence begins with listening for the `support_handoff` payload. The integration then persists that payload to a backend, where it serves to enrich CRM (customer relationship management) records or tickets, and routes the customer into the live support workflow.